Sending a message only to users who haven't completed setup is an example of a behavioral or attribute condition, recorded in notes on who gets an email and who skips it. When the email goes out is recorded too, as a number of days after the previous email or the trigger event. That schedule may be flagged to shift with engagement, for instance going out earlier for someone who opened without clicking. Timing and segment/condition notes are both per-email elements of the email-sequence skill in the Marketing plugin of Anthropic's knowledge-work-plugins repository.